**`tool_search_tool_result`**

`tool_search_tool_result` is the content block that reports a tool search in a Claude Messages API response. It has a `tool_use_id` and a `content` that is either a `tool_search_tool_search_result` or a `tool_search_tool_result_error`. The search result contains `tool_references`, an array of `tool_reference` blocks, and each of those gives a `tool_name` string.

```json
{
  "type": "tool_search_tool_result",
  "tool_use_id": "...",
  "content": {
    "type": "tool_search_tool_search_result",
    "tool_references": [{"type": "tool_reference", "tool_name": "..."}]
  }
}
```